`MantleClient` replaces `Anthropic\Client` when PHP code moves from the Claude API to the Messages-API endpoint on Amazon Bedrock. It lives in the `Anthropic\Bedrock` namespace of the Anthropic PHP SDK and takes an `awsRegion` argument. Swapping the class is half of the change, because model IDs on Bedrock also carry an `anthropic.` prefix.

```php
use Anthropic\Bedrock\MantleClient;

$client = new MantleClient(awsRegion: 'us-east-1');
$message = $client->messages->create(
    model: 'anthropic.claude-opus-5-5',
    maxTokens: 16000,
    messages: [['role' => 'user', 'content' => 'Hello']],
);
```

Reading AWS credentials from the environment needs `composer require aws/aws-sdk-php`.